**Q: An async call is unfinished and my thread just produced a `compaction` block. I assume I throw away everything before the block and turn compaction off for now?**

Neither. On a message thread (Messages API, beta) that sends the `compact_20260112` edit for compaction at a token threshold, the thing you drop in this situation is the `thread` field. Build the next request from your own copy like this:

- Send the full conversation, without `thread`.
- Keep sending the `compact_20260112` edit.
- Keep the messages that come before the `compaction` block.
- Pass the block back after those messages.

Requests stay unthreaded until a later `compaction` block has a summary with no call running at it. The steps appear under "When an async tool call is still running" at `https://platform.claude.com/docs/en/build-with-claude/compaction-threshold.md`.